Claude in Amazon Bedrock (`bedrock-mantle`) and Claude on Amazon Bedrock (`bedrock-runtime`) are two ways to reach Claude on Amazon Bedrock, with names that differ by one word. The first, `bedrock-mantle`, serves the Messages API at `/anthropic/v1/messages`. The second, `bedrock-runtime`, is for the `InvokeModel` and `Converse` APIs and for SDK clients such as `AnthropicBedrock`. Both use the cloud platform's credentials.